Ninety minutes after a single fallback, a tax-form walkthrough is still being answered by the backup model, and the app still uploads the entire chat on each turn.

Sticky routing can explain this. It affects apps that pair message threads (beta header `message-threads-2026-08-12`) with server-side fallback on the Claude API. It begins when a create request, or a request without `thread`, falls back. For roughly an hour, later create requests for that conversation that carry `fallbacks` might go directly to the fallback model, with the requested model never tried. None of those turns is stored, and every answered one resets the hour.

Continue requests neither trigger nor use this routing. It also doesn't apply to an organization or workspace with zero data retention or customer-managed encryption keys. To get a stored thread at once, create one on the fallback model without `fallbacks`.